The log message `cannot downgrade` ends a redeploy of an old self-hosted Claude Managed Agents release and sends the operator to the other rollback method, restoring the database backup. Where it shows up depends on the platform. On Kubernetes it is in the migration job's log, and the operator waits for Helm to fail before moving to the restore. On Docker Compose it is in the output of `docker compose logs`, checked after `docker compose up --build -d` fails in the old directory.